**A growing history on a long agent run**

After many steps, a data-cleanup agent has a long conversation, and its client code is tempted to swap the first thirty turns for a paragraph of summary. If the agent runs on a Claude model with preserved thinking, that swap makes each subsequent thinking block invalid and exposes the request to a 400 error from the Claude API. Leave the earlier turns untouched. Use mid-conversation system messages and server-side context management, the recommended alternatives to summarizing turns in place.